AWS KMS, Google Cloud KMS, and Azure Key Vault are the three places where an organization can create the key that Anthropic will use to encrypt some of its Claude data. A company working in Azure, for instance, would provision the key in its own Azure Key Vault. This arrangement is Anthropic's customer-managed encryption key feature (CMEK), which eligible organizations can enable on Enterprise plans or the Claude Platform.